A head of research asks under what conditions the agent is supposed to halt instead of pressing on with an earnings note. The earnings-analysis skill in the earnings-reviewer plugin of Anthropic's financial-services repository lists red flags at the end of the materials-gathering step and tells Claude to stop if any one of them is true.

The seven flags are these: Claude did not actually search for or access the earnings materials; it is working from memory or training data instead of current documents; the release date is more than 90 days old; it cannot state the exact date of the release; the transcript date does not match the release date; the materials show different quarters, such as a Q3 release with a Q2 transcript; or it grabbed the first result without verifying the date.